**Q: What does "group sync" change in Claude Enterprise?**

A SCIM group sync updates your Claude Enterprise organization's record of which SCIM groups exist and who belongs to them. These are the groups you've pushed from your identity provider to WorkOS, the integration that connects it to Claude.

That record has practical effects. Group membership determines which capabilities members with custom roles can use, along with group spend limits. For example, after you move a custom-role member between pushed groups in your identity provider, a group sync updates the membership that those capabilities depend on. Seats, seat tiers and seat roles are covered by the separate member sync, and a manual sync lets you choose members, groups, or both.